# Worked example: reading one row of a spend limit report

A Claude Enterprise administrator calls List Effective Spend Limits in the Claude API (`GET /v1/organizations/spend_limits/effective`, not available to Claude Console organizations). This sample row uses placeholder text for some strings:

```json
{
  "actor": {
    "deleted": true,
    "email_address": "email_address",
    "name": "name",
    "type": "user_actor",
    "user_id": "user_01WxYzAbCdEfGhJkMnPqRsTu"
  },
  "amount": "50000",
  "auto_raise": {
    "expires_at": "2019-12-27T18:11:19.117Z",
    "reverts_to": {"amount": "50000", "type": "amount"},
    "spend_limit_increase_request_id": "spend_limit_increase_request_id"
  },
  "currency": "USD",
  "period": "daily",
  "period_to_date_spend": "12050.5",
  "scope": {"type": "user", "user_id": "user_01WxYzAbCdEfGhJkMnPqRsTu"},
  "source": {"type": "user", "user_id": "user_01WxYzAbCdEfGhJkMnPqRsTu"},
  "spend_limit_id": "spend_limit_id"
}
```

**Who is it?** The `actor` has type `user_actor`, which marks a user in the organization. It carries a tagged `user_id` along with `name`, `email_address` and `deleted`. For an account that has really been deleted, `name` and `email_address` are `null`.

**How much money?** Both monetary values are strings in the minor unit of `currency`, which is cents for USD. A daily `amount` of `"50000"` is therefore $500.00. The spend of `"12050.5"` includes half a cent and equals $120.505, leaving 37949.5 cents under the limit.

**Where does the limit come from?** Here `scope` and `source` are identical `user` objects. A `source` of type `user` means the limit is the member's own per-user limit.

**Why is `auto_raise` filled in?** It is non-null only when `source` is the member's own per-user limit and that limit has an automatic raise. Its three fields give the RFC 3339 expiry (`expires_at`), what the revert does (`reverts_to`, here restoring an earlier amount of `"50000"`), and the increase request whose automatic approval set the limit (`spend_limit_increase_request_id`).